**Stop procedure for a Claude Managed Agents session**

A Claude Managed Agents session on Claude Models on Google Cloud (Anthropic managed), the Anthropic-run Claude API reached through a Google Cloud project, is halted with a fixed sequence:

1. Send a `user.interrupt` event to the session, and make sure no `user.message` event follows it.
2. Watch the session's status until it reads `idle`.
3. Archive the session or delete it, provided it isn't needed anymore.

Revoking the creator's Google Cloud access is no substitute for this sequence, because a running session continues after a revocation.